**Q: Isn't it cleaner to give Claude one small tool per operation? I have `create_pr`, `review_pr` and `merge_pr` defined in my Claude API request.**

For tools that Claude has to choose among, the recommended design goes the other way. Group related operations into fewer tools. Your three pull request tools could become a single tool with an `action` parameter that says whether to create, review or merge.

The reason is selection. A smaller number of more capable tools cuts down ambiguity about which one to call, and it makes the tool surface, meaning the full set of tools you expose, easier for Claude to navigate.